**Memory versions in Claude Managed Agents: delete or archive?**

Neither. Memory Versions, the resource under `memory_stores.memory_versions` in the Managed Agents SDK (beta), have no `delete` method and no `archive` method. What they offer in place of those is `redact`.

In Python and TypeScript the method is `client.beta.memory_stores.memory_versions.redact`, next to `list` and `retrieve`. Go calls it `client.Beta.MemoryStores.MemoryVersions.Redact`, next to `List` and `Get`.

The neighboring resources follow different rules, which is where the confusion tends to start. Memory Stores have both `delete` and `archive`, Memories have `delete` only, and Memory Versions have `redact` only.